A command-line tool for a game studio's build team shows the Claude message batches used for dialogue drafts. Printing everything at once floods the terminal, so the developer wants one screenful, then a pause until someone presses Enter.

Manual pagination in the Anthropic C# SDK gives that control. A page object exposes three members: the `Items` property holds the current page's results, the `HasNext` method reports whether another page exists, and the `Next` method requests it. The tool prints `Items`, stops when `HasNext()` is false, and otherwise waits for input before moving on:

```csharp
var page = await client.Messages.Batches.List();
while (true)
{
    foreach (var item in page.Items)
    {
        Console.WriteLine(item);
    }
    if (!page.HasNext())
    {
        break;
    }
    Console.ReadLine();
    page = await page.Next();
}
```

For fetching all pages automatically, the SDK offers `Paginate` instead.